The pull request looks like a one-line change: a beekeeping-log assistant swaps `claude-sonnet-4-6` for `claude-sonnet-5-6`. A reviewer notices that the Python client is still created with `region="us-east5"`.

That combination isn't served. On Claude Models on Google Cloud (Google managed), a single-region value like `"us-east5"` selects a regional endpoint, and regional endpoints carry Claude Sonnet 4.6 and earlier models only. Anything newer, Claude Sonnet 5.6 included, has to be called through the global endpoint (`"global"`) or a multi-region endpoint (`"us"` or `"eu"`).

The upgrade becomes a two-line change. The team picks global, the recommended type:

```python
from anthropic import AnthropicVertex

client = AnthropicVertex(project_id="MY_PROJECT_ID", region="global")

message = client.messages.create(
    model="claude-sonnet-5-6",
    max_tokens=1024,
    messages=[{"role": "user", "content": "Summarize this hive inspection."}],
)
```

Choosing `"us"` would also be a supported endpoint type and would keep requests within United States regions.